# `workspace_` and `enterprise_` pairing codes in Claude Tag

`workspace_` and `enterprise_` are the prefixes of the two Claude Tag pairing codes that Claude includes in its reply when a Grid org admin sends `@Claude connect` on Slack Enterprise Grid. The code starting with `workspace_` is the workspace code, and the one starting with `enterprise_` is the Grid-wide code. Like all Claude Tag pairing codes, they are single-use and expire 15 minutes after posting.